**Questions and answers: first steps with the Anthropic C# SDK**

*Which commands get me to a running Claude API program?*

Run `dotnet new console`, then `dotnet add package Anthropic`. Edit `Program.cs` and start it with `dotnet run`. This sequence gives you the `.csproj` project file along with its reference to the Anthropic package.

*Should the code file declare the package too, with `#:package Anthropic@*`?*

No. That directive is syntax for .NET file-based apps, and so is the `#!/usr/bin/env dotnet` shebang. If either line is present while an existing `.csproj` compiles the file, the build fails with `CS1024: Preprocessor directive expected`. Keep `Program.cs` to `using` statements and then top-level statements (code written outside any class), and let the `.csproj` carry the package reference.

*Why can't I write `await foreach` over `client.Models.List()`?*

The call hands back a `Task<ModelListPage>`, a task that yields a page object. The task itself is not async-enumerable, so the loop does not compile. Await the task and loop over the page:

```csharp
var page = await client.Models.List();
foreach (var m in page.Items)
{
    Console.WriteLine(m);
}
```

*Does that loop cover every model?*

It covers only the page that was returned, because `Items` holds a single page of results. To go through all pages, call `Paginate()` on the page object, which does work with `await foreach`:

```csharp
var page = await client.Models.List();
await foreach (var m in page.Paginate())
{
    Console.WriteLine(m);
}
```

In both snippets, `client` is an `AnthropicClient`, created with `AnthropicClient client = new();` after `using Anthropic;`.